Lower token usage together with higher reliability and performance is what Claude gains from scripts that carry out boilerplate actions, Anthropic said on November 12, 2025, naming this among the core benefits of skills. Its example involved artifacts, the interactive content Claude shows alongside a chat, where a frontend must end up as one HTML file. Scripts help Claude set up a basic React repo efficiently and, after the editing is finished, use Parcel to bundle the whole project into a single file. These scripts belong to the web-artifacts-builder skill.